**Q: We'd love for an MCP server to just call our endpoint when something happens instead of us keeping a stream open. Possible? And is it register-once-and-forget?**

It is possible, but it isn't register-once. The webhook delivery mode of the Model Context Protocol Events extension, as SEP-3415 (created 2026-10-05) defines it for protocol revision `2026-07-28` and later, works this way: your client calls `events/subscribe` to register an `https` callback URL, and the server then POSTs signed events to that address. The registration runs under a TTL (time to live), and refreshing that TTL is the client's job. Delivery modes are advertised per event type and none is mandatory, so confirm that the event type you want offers webhook.